**Checking whether a Claude model's calls can be traced**

To find out whether requests to a given model can be traced as spans, look for its ID by family:

- Opus: `claude-opus-5-6`, `claude-opus-5-5`, `claude-opus-5`, `claude-opus-4-8`, `claude-opus-4-7`, `claude-opus-4-6`, `claude-opus-4-5-20251101`
- Sonnet: `claude-sonnet-5-6`, `claude-sonnet-5-5`, `claude-sonnet-5`, `claude-sonnet-4-6`
- Haiku: `claude-haiku-5-5`, `claude-haiku-4-5-20251001`
- Fable: `claude-fable-5-2`, `claude-fable-5-1`, `claude-fable-5`
- Mythos: `claude-mythos-5-2`, `claude-mythos-5-1`, `claude-mythos-5`, `claude-mythos-preview`

Each of these is a supported model for OpenTelemetry tracing with the Anthropic SDK.